If a Claude API client must reduce history itself instead of using server-side edits, some models leave it two options. It can start over from a single summary message with none of the earlier turns replayed. Alternatively, it can collapse bulky tool results and then remove all thinking blocks that come after the pruned point, giving up that reasoning. The models with this restriction are those that run the preserved-thinking check, and Anthropic's Preserved thinking page says which they are.